Token Weather, the Claude Code mod that forecasts context-window use above the prompt, displays real numbers, not estimates. After each main-loop turn it makes this call and reads the `context` part of the result:

```text
$.session.usage()
```

Three fields of `context` matter. `tokens` is the count of input tokens the last response was answered over, with uncached, cache-written and cache-read tokens added together. `window` is the context window of the session's model. `percent` is `tokens` over `window`. The mod is part of the anthropics/claude-code-playground repository.